Who reviews the Safety Cases, and who holds the bucket and key? For one kind of Claude platform, the answer to both is each individual customer. That same platform has no role in marking customers as eligible for Enterprise Frontier Safeguards (EFS) and isn't given Anthropic's eligibility list. These rules describe the arrangement in which Anthropic has told the platform that its customers apply directly to Anthropic.